**PHP SDK: `getItems()` or `pagingEachItem()` for listing organization members?**

Pick `pagingEachItem()` when you need every member, and `getItems()` when a single page is enough. Members are listed through Anthropic's Admin API like this:

```php
$page = $client->beta->organization->users->list(limit: 10);

$page->getItems();        // one page only
$page->pagingEachItem();  // auto-pages through the results
```

Auto-paging means the SDK goes on to fetch the following pages for you. It has a version condition: `->pagingEachItem()` auto-pages in PHP SDK version 0.55.0 and later, so check your installed version before relying on it. Code that reads only `->getItems()` misses anyone who falls on a later page. The Admin API itself is in SDK releases from August 26, 2026 on.